**Q: How is status structured on `anthropic_beta_external_storage`? Plain string?**

It's a nested attribute. In the Anthropic Terraform provider, the `status` attribute of the `anthropic_beta_external_storage` data source has four nested read-only attributes: `active`, `available`, `draining` and `pending_configuration`.

Three of them, `active`, `available` and `draining`, contain `healthy` (whether the bucket passed its latest recorded check) and `last_checked_at` (when that check ran, in RFC 3339). The documentation warns that `healthy` can stay `true` after the bucket stops working, so it shouldn't be used for monitoring. `draining` also contains `removal_started`, read as `status.draining.removal_started`.